Verification of a C2PA Content Credential, the signed manifest on supported media from the Claude API's code execution tool, works with any C2PA-compatible tool. One option is c2patool, an open-source command-line utility. A check that finds nothing is inconclusive. Re-encoding, format conversion, screenshots, and tools that strip metadata all remove the credential, so a file without one may still have been produced with Claude.